**Skill descriptions get longer as they are tuned**

Revising an Agent Skill's `description` for better triggering can mean adding context about when the skill is useful or spelling out what it does not do, and the text tends to lengthen over the course of optimization. For that reason, an author should measure the description after every revision and confirm it stays under 1024 characters, the hard limit set for this field by the Agent Skills specification.